**Unrecognized `type` values in `purview_sensitivity_labels`**

`purview_sensitivity_labels` on the `claude_project_document_uploaded` activity of Claude's Compliance API holds an answer about the Microsoft Purview sensitivity labels of the file behind an uploaded project document. The documented forms are `Found`, `NotApplicable`, `Unreadable` and `NotChecked`, or null, and the answer's `type` says which kind it is. Software that reads this field from `GET /v1/compliance/activities` should treat any `type` that it does not recognize as an answer that is not known.